Claude Docs offers two starting points for creating a doc. In any conversation, you can ask Claude for one, begin your request with `/docs`, or select "Output" and then "Docs" from the message box. From the Artifacts tab, you select a Docs template from the gallery and describe the doc you want. If the Artifacts page shows no templates, click "New" in the top right first.